**Our org has zero data retention, so the Claude Tag API rejects every POST. Removing a channel normally means turning Claude off there first. Are we stuck with channels we can't remove?**

No. With a restricted compliance configuration such as zero data retention, the Claude Tag API (beta, Claude Enterprise only) refuses `POST` requests but continues to accept `DELETE` requests. Your organization also gets an exception that others don't: it can remove a channel even while Claude is on in it. Other organizations must set `enabled` to false first. You can skip that step and send the removal request directly.